**The session's copy of `agent` versus the underlying agent**

A session's `agent` in Claude Managed Agents (beta) is its own copy, and it can't be updated while a workflow run (an execution of an agent-written program that runs many agents) is open. Adding other fields such as `budget` to that update gets the entire request rejected. The underlying agent does accept updates during a run, but the session goes on with its copy. To change the session's `agent`, ask the agent to stop its runs or wait for each `workflow_run.status_ended`.